Adalat AI's WhatsApp chatbot, built on the Claude API, is described in Anthropic's case study as India's first AI-powered national case information helpline. Anyone in the country can use it to search for their court case, check its status, review the case history, see the next hearing date and download orders. It runs on WhatsApp, a platform that more than 500 million people in India already use daily.